**Claude Opus 5.5, Opus 5.6 and Sonnet 5.6: always-on thinking**

Claude Opus 5.5, Claude Opus 5.6 and Claude Sonnet 5.6 think on every Messages API request. Two request shapes are valid and mean the same thing: leaving `thinking` out of the body, or sending this:

```json
"thinking": {"type": "adaptive"}
```

Two others return a 400. One is `{"type": "disabled"}`, which fails whatever `output_config.effort` is set to. The other is a thinking budget (`budget_tokens`). Depth is adjusted through `output_config.effort`.